When information about an account is thin or missing, Claude is expected to say so explicitly in the account plan. Any insight it does offer has to rest on actual data. Both requirements are instructions in the `generate-account-plan` command, which produces strategic account plans for a given company name or domain as part of the Common Room plugin in Anthropic's knowledge-work-plugins GitHub repository.